**Q: In the Zoom plugin for Claude, how are the OAuth scopes for Zoom Phone common areas laid out?**

Each endpoint appears twice, once with a scope ending in `:admin` and once with a scope ending in `:master`. The list is in `skills/oauth/references/granular-scopes.md`, the granular OAuth scopes reference of the partner-built Zoom plugin in the anthropics/knowledge-work-plugins repository. That file maps Zoom API endpoints to granular scopes, which are OAuth permission strings such as `phone:write:common_area:admin`. Under Zoom Phone, its Common Areas table gives "Add a common area" one row for `phone:write:common_area:admin` and a second row for `phone:write:common_area:master`. Every other Common Areas endpoint follows the same pairing, and none of them is listed with an unsuffixed scope.